**Risk register for a Linked billing pilot**

A team preparing to pilot Linked billing on the Claude API keeps this register. The feature lets an app bill requests to an organization that someone has linked to it. Test users are the named people who can link before the app is live.

**R1. The platform changes under us.** Claude Platform OAuth, the basis of Linked billing apps, is a Beta Service: prerelease software offered under our agreement with Anthropic, such as the Commercial Terms of Service, and the Service Specific Terms. Its endpoints, parameters and behavior can change during the beta, and it might not suit production use. *Response:* keep the integration small and easy to revise.

**R2. Testers are surprised by a bill.** Anthropic charges a test user's organization real money for requests we bill to it, as for any customer. *Response:* say so before anyone links.

**R3. A tester lacks the right role.** Linking requires Admin or Billing in the organization being linked. *Response:* confirm roles first.

**R4. Our own link stops working.** We may link the organization that owns the app until the app is live. If Anthropic has limited us to billing customers, that link functions only in **Testing** status, and after publishing its requests get `linked_billing_required`. *Response:* don't build demos on it.

**R5. A removal cuts more than intended.** Deleting a test user ends all connections they approved, possibly a customer's during a live app's change review. New requests billing those organizations typically stop within about 10 seconds with `user_profile_billing_not_authorized`. *Response:* review approvals first.

**R6. We misread the failure.** An ended connection's access token can produce `401 authentication_error` instead. *Response:* check recent removals on either error.